Devon manages a team of junior developers at an agency and wants to narrow the permission modes they can use, rather than reminding them in every onboarding session. Two switches on the **Capabilities** page of the Enterprise Admin Console, under **Organization settings > Desktop 3P**, cover this for Claude Code in the terminal. With **Disable bypass permissions mode** set, Claude Code refuses bypass permissions mode. With **Allow Auto mode** turned off, developers can't use Auto mode. The two switches point in opposite directions: the first restricts when it's on, and the second restricts when it's off. The second one also changes how sessions begin, because interactive terminal sessions start in Auto mode by default unless **Allow Auto mode** is off.